A bookkeeping product sends Claude two kinds of image: desktop screenshots at 1920x1080 and invoice scans at 1075x1520. The developer's tests expect the screenshot to become 1568x882 and the scan to pass untouched, and highlights in both are misplaced.

The model she calls is on the Claude API's standard image tier, which covers every model other than Claude 4.7 and later. That tier allows a long edge of 1568 px and 1568 visual tokens, counted as `ceil(width / 28) * ceil(height / 28)`. Both limits must hold.

The correct expectations are these. A 1920x1080 screenshot is resized to 1456x819, not 1568x882. A 1075x1520 scan is resized to 924x1307 even though both of its sides are under 1568 px, because it exceeds the token limit. Her coordinate conversion should divide by those sizes.